# Design Note: Rolling Out Claude Data on a Team or Enterprise Plan

**Scope.** Claude Data, formerly called Claude Dashboards, turns plain-language questions about company data into dashboards, data stories, short videos and letters. This note lists the decisions that Owners and Primary Owners make for it on Team and Enterprise plans.

**Where the controls are.** The settings below are in Organization settings > Artifacts, at claude.ai/admin-settings/artifacts, in two places:

- **Templates** is where owners manage Claude Data itself.
- **Data** holds the settings for two beta features: certified queries, which are official queries a data team has approved, and live sharing, which lets people in the organization see results from the sharer's connections. Each has its own setting, distinct from the one under **Templates**.

**Defaults.** A Team organization has Claude Data and both betas on by default. In an Enterprise organization, Claude Data turns on by default on November 20, 2026, unless an owner has already saved a setting, and both betas are off by default.

**Choosing the audience.** An Enterprise owner who wants only some groups to use Claude Data, such as finance and sales operations, can restrict it to those groups with custom roles. This option applies to Enterprise plans.

**Usage.** Work done in Claude Data counts toward the plan's usage limits, the same as a person's other work with Claude.

**Example decision.** An Enterprise company wants its analysts to start with dashboards and to try live sharing later. The owner manages Claude Data under **Templates**, limits it to the analyst group with a custom role, and leaves the live sharing setting under **Data** at its default of off.